**How much more memory does file support take?**

Plan for 1 GiB of extra memory before turning on the Files API, in preview on self-hosted Claude Managed Agents. With Docker Compose, verify that the host has that much available. With Kubernetes, raise the server's figures. A request of `2560Mi` and a limit of `7Gi` assume that you started from the chart's defaults, and they go in the `server.resources` block:

```yaml
resources:
  requests: {memory: 2560Mi}
  limits: {memory: 7Gi}
```